The setting that disables only up-front thinking has a narrow use on the Claude API. It improves time to first visible output, the wait before a user sees anything, solely where replies would otherwise open with a long think. It can also reduce quality. Some Claude models accept it at some effort levels, and others reject it.